**Who is Claude's RingCentral Chat plugin meant for? Only whole teams?**

It targets individuals as well as teams. The listing for RingCentral Chat, a Beta plugin that links Claude with RingCentral Team Chat, says it is designed for people who want to use AI for three things. The first is automating administrative chat tasks, the second is catching up on fast-moving discussions, and the third is collaborating efficiently inside RingCentral Team Chat. A single person trying to keep pace with busy conversations fits that intended audience just as a group does.